**There's a `session_rate_limited_error` in my run history at 14:00 and then nothing until 15:00. I expected some backoff attempts in between.**

None are made. When a scheduled deployment in Claude Managed Agents (beta) hits a rate limit while creating its session, the attempt is written right away as a deployment run (the record of one trigger attempt) with `session_rate_limited_error`, and it isn't retried. The next try is simply the next scheduled occurrence, which for an hourly schedule is the 15:00 run. This covers session creation only; rate limits on the API calls made inside a session are handled by the session itself. The Python SDK can list failed runs:

```python
for run in client.beta.deployment_runs.list(
    deployment_id=deployment.id,
    has_error=True,
):
    print(run.created_at, run.error.type, run.error.message)
```